An agent definition in Claude Managed Agents could stay untouched while one session ran with a different set of tools, skills, or MCP servers. The same held for swapping the system prompt or the model. This became possible on June 30, 2026, and it was set when the session was created. The mechanism was the `agent` field, passed with `type: "agent_with_overrides"`.